Someone at a catering marketplace changed the callback settings for its order-handling agent, and on the same afternoon a workspace was archived. The on-call engineer opens AWS CloudTrail to find out who did each thing and has to choose which category of event to search.

For Claude Platform on AWS, CloudTrail sorts every action into Data events (high-volume, data-plane operations) or Management events (control-plane operations). Both of her questions fall under Management events, for different reasons.

Webhook and vault actions are Management events because they hold secrets, namely webhook signing secrets and vault credentials, and benefit from default-on audit logging. Workspace actions such as `ArchiveWorkspace` are Management events because they are organization-scoped control-plane operations. External key, telemetry destination, compliance and rate limit increase request actions belong to that second group as well. She filters on Management events for both searches.